**Where in Claude can I see all the design systems we have and who can use them?**

Open Settings > Design systems, or choose Manage design systems at the foot of the + > Design system menu, which leads to the same page. It lists your own design systems, those shared with you and those shared with your organization. The Usable by column shows who can use each one, and a Default badge marks the default. From the row menu you can open, share, rename or delete your own. Owners of Team and Enterprise organizations also see every design system shared with the organization under Organization settings > Artifacts, where they can set or remove the default. The feature is in beta on Pro, Max, Ultra, Team and Enterprise.